A hotel guest is on the phone with the reservations desk and must read out a code so the clerk can see her booking page. Omar, who builds the hotel's site, has to decide which code to put on her screen.

With the Zoom Cobrowse SDK, the right value arrives through the customer-side `pincode_updated` event. The get-started guide in the partner-built Zoom plugin for Claude treats `payload.pincode` as the authoritative PIN for agent join and warns against showing or relying on provisional PIN values from backend or session placeholders.

```javascript
session.on("pincode_updated", (payload) => {
  document.getElementById("pin-display").innerHTML =
    `<p><strong>Your PIN:</strong> ${payload.pincode}</p>
     <p>Share this with your support agent</p>`;
});
```

Omar registers this listener on the `session` object after initialization succeeds. The guest then gives the displayed PIN to the clerk, who uses it to join.